"Deleted," reports the lookup bot at a car-rental group, but the branch manager is staring at that very conversation in claude.ai. The bot translates every `Chat conversation not found` response into that one word.

The Claude Compliance API returns this 404 `not_found_error` when the ID matches no chat readable through the API, and deletion is only part of that. The chat might have been hard-deleted by an earlier API call, removed by the organization's retention policy, or it might belong to an organization that the calling key cannot read.

The bot's next step is to confirm the ID against a recent `claude_chat_created` or `claude_chat_viewed` activity in the Activity Feed. If the activity is recent and the read still fails, the chat was hard-deleted (through the API or by retention expiry) or sits outside the key's scope.